**Does the Claude apps gateway have to run as root? Our minimal image has no home directory it can write to, and I figured root was the fix.**

Root isn't required, since the gateway runs as any user. What it needs is a state directory it can write to, and minimal container images don't offer a writable home. Point the `CLAUDE_CONFIG_DIR` environment variable at a writable path:

```text
CLAUDE_CONFIG_DIR=/tmp/.claude
```

The path `/tmp/.claude` is an example, and another writable location also works. This directory is separate from the gateway's config file, `/etc/claude/gateway.yaml`, which you mount read-only.